Analysts who get one-off questions from the business week after week want their naming conventions and list of certified metrics to be in place each time they start. In Claude Cowork, the way to keep both attached is to take the working folder that already holds the schema, metrics library and data dictionary, and turn it into a Cowork project.